The evaluate-role skill is the part of the Recruiter BFF job search plugin for Claude that scores a single job posting. It measures the posting against the user's background and against what the user wants, then gives a straight apply-or-skip answer. The skill is used when someone pastes a job description or a link to a posting and asks whether they should apply.